**`allowed_domains`: one field, two roles**

`allowed_domains` does a different job on each web tool in Claude Managed Agents (beta). On `web_fetch` it is a security control, because any URL that the agent fetches can carry data to the site it points to. Name only the sites the agent needs. On `web_search` it limits results, along with the page text they include, to the listed sites, which should be ones you trust to be accurate. The search query itself still reaches the search provider regardless of the list.